**Five minutes: how long stored work lasts**

Timing decides whether Claude can reuse earlier work on Amazon Bedrock. Several requests about one long document, sent in quick succession, can share the processing done for the first of them. A request sent an hour later finds that work gone. The limit behind this is the lifetime of the cache in prompt caching, which the Claude with Amazon Bedrock course on Claude Academy puts at 5 minutes. Closely spaced repeats of identical content are therefore the best fit for the feature.